The Claude Cookbooks issue guidelines name four things the anthropics/claude-cookbooks repository generally does not accept as cookbook proposals. Translations of external frameworks or projects into the SDK are on the list, as are notebooks that primarily promote external tools or services. Content that duplicates existing official documentation is also generally turned down, along with proposals that lack concrete implementation plans.